**How to migrate design systems from standalone Claude Design into Claude**

A design system records a company's design decisions once, so that Claude can apply its colors, type and components to decks, designs and prototypes. In Claude, design systems are in beta on Pro, Max, Ultra, Team and Enterprise plans. Teams that built theirs in standalone Claude Design (claude.ai/design) can migrate them instead of rebuilding them. The standalone version is closing.

1. **See what is still waiting.** In Settings > Design systems, anything not yet migrated carries a Standalone tag. Such a design system is absent from the + menu, and Claude can't use it in conversations.
2. **Have one person run the migration.** It starts from the Artifacts page and covers the whole organization at once. The person who runs it doesn't need to be an owner, and the originals are left unchanged.
3. **Finish each design system separately.** The owner of that design system opens it, selects Finish the migration and sends the request to Claude. If a message says the request was copied, the owner pastes it into a conversation with Claude and sends it.
4. **Review the result.** Claude reorganizes the files so that each section can be previewed and edited on the page. Before this is done, you can still make changes by asking Claude.

If you can't find where to start, a colleague may already have run the migration, and Settings > Design systems shows what came over. Design systems may also be off for your organization, in which case an owner turns them on under Organization settings > Artifacts.